**Q: We just received a subpoena. Since Anthropic's legal plugin has subpoena templates, I assume I can fill one in and send it as our answer?**

That assumption is mistaken. The legal-response skill (`/legal-response`) in Anthropic's Legal Productivity Plugin attaches a critical note to this category: "Subpoena responses almost always require individualized counsel review. Templates serve as starting frameworks, not final responses."

The subpoena / legal process category does offer four sub-categories of template: acknowledgment of receipt, objection letter, request for extension and compliance cover letter. You reach them with the inquiry type `subpoena`. Each is a starting point for counsel to work from, and the command as a whole assists with legal workflows without providing legal advice.